**`NotFound` and `Unsupported` as termination errors in MCP Events**

`NotFound` and `Unsupported` are the `error` values a Model Context Protocol (MCP) server gives when it terminates a subscription because the event type itself changed. The Events extension (SEP-3415, Final, created 2026-10-05) assigns `NotFound` to an event type that was removed, with this `data`:

```json
{"kind": "event"}
```

`Unsupported` applies when the schema was changed incompatibly in place. Its `data` names the affected schema in `feature`, either `"payloadSchema"` or `"inputSchema"`:

```json
{"feature": "payloadSchema", "reason": "schema_changed"}
```